**Closing my span when the Claude call throws**

*I currently call `$span->end()` on the line after the SDK call, and detach the scope somewhere later. Good enough?*

Change both the placement and the order. With the Anthropic PHP SDK inside an application's OpenTelemetry span, put the call in `try` and the cleanup in `finally`, so the cleanup also runs after an exception. Detach the scope first, then end the span:

```php
$scope = $span->activate();

try {
    $client->beta->sessions->events->send(
        $session->id,
        events: [
            [
                'type' => 'user.message',
                'content' => [['type' => 'text', 'text' => 'Summarize the open issues']],
            ],
        ],
    );
} finally {
    $scope->detach();
    $span->end();
}
```

`$scope` is the value that `activate()` returned when your span became the active one. The call shown sends an event to a session through the SDK's beta namespace.